Variance trending, as described by the variance-analysis skill in Anthropic's finance plugin (knowledge-work-plugins repository), means tracking how variances evolve over the year to identify systematic bias. Consistently favorable variances may mean the budget is too conservative, known as sandbagging. Consistently unfavorable ones may mean the budget is too aggressive or that there are execution issues. A growing unfavorable variance points to deteriorating performance or unrealistic targets. Shrinking variance is the normal pattern of forecast accuracy improving through the year, and volatile variance points to an unpredictable business or poor forecasting methodology.